Where does a newly added certificate authority (CA) show up for someone who administers an MCP tunnel in Claude Enterprise? It appears on that tunnel's page, found at https://claude.ai/admin-settings/tunnels under **Organization settings > Tunnels**. Organizations that have enabled the Compliance API see it there as well. Whichever record an administrator reads, the information has traveled through Anthropic's content delivery network (CDN) to get to them.